**Q: We'd like our MCP server listed under our company's domain instead of an `io.github.` name. Is GitHub login the only way into the MCP Registry?**

GitHub is one of several authentication methods that the MCP Registry supports. For your goal, look at DNS authentication, which enables custom domains as server name prefixes.

The method and the name are linked. Under GitHub authentication the server name must start with `io.github.your-username/`, so that route won't give you a company-domain prefix. Whichever method you choose, the Registry verifies that you control the namespace in the `name` field of `server.json`, and a mismatch between method and namespace format produces "You do not have permission to publish this server". The MCP Registry is currently in preview.